**`client.messages.countTokens` arguments in the Claude API TypeScript SDK? Sync or async?**

Async: await it exactly as you await `client.messages.create`. The arguments mirror the request you're planning to send. Pass the `model` ID, such as `"claude-opus-5-6"`, the `messages` array, and the `system` prompt. A tidy approach is to keep those values in variables and feed the same ones to both the count and the later real call, so the count describes the request you actually send. The token total comes back in `input_tokens`.

```typescript
const system = "You review pull requests.";

const countResponse = await client.messages.countTokens({
  model: "claude-opus-5-6",
  messages: messages,
  system: system,
});

const response = await client.messages.create({
  model: "claude-opus-5-6",
  max_tokens: 16000,
  system: system,
  messages: messages,
});
```